Error checks land in two different places when Go code drives a Claude Managed Agents session through the Anthropic SDK's beta API. Sending follows the usual pattern, since `Events.Send` hands back an error immediately. Opening the SSE stream does not: `StreamEvents` yields only the stream, so there is no `err` to assign there, and `stream.Err()` after the loop is where a problem shows up.

```go
stream := client.Beta.Sessions.Events.StreamEvents(ctx, session.ID, anthropic.BetaSessionEventStreamParams{}) // one value
defer stream.Close()
_, sendErr := client.Beta.Sessions.Events.Send(ctx, session.ID, params) // check sendErr here
```

`params` stands for an `anthropic.BetaSessionEventSendParams` value.